Claude Tag brings Anthropic's assistant Claude directly into Slack. There are two ways to talk to it: through the AI assistant header, which is reachable from any channel or conversation, or by tagging Claude in a thread. When Slack is connected to Claude, Claude searches the workspace's channels, direct messages and shared files to find context for better responses and research.